Why might the batch group be nowhere in a default listing of a Claude workspace's rate limits? The workspace hasn't overridden it, so the organization-level limit is inherited, and the default Rate Limits API workspace response shows overrides only. The organization endpoint reveals the inherited numbers. To get them from the workspace endpoint with the Anthropic Python SDK, add `include_inherited`:

```python
client = anthropic.Anthropic()

rate_limits = client.organization.workspaces.rate_limits.list(
    "wrkspc_01JwQvzr7rXLA5AGx3HKfFUJ",
    include_inherited=True,
)
```